Suppose a company runs Claude on Amazon Bedrock and wants its IAM users to stop authenticating with long-term bearer tokens, which AWS calls API keys. Denying them on `bedrock-mantle` alone leaves a gap, since the same token is also accepted by `bedrock-runtime`. The administrator therefore writes one Deny statement per endpoint. Both statements cover every resource with `Resource` set to `*`, and both compare the endpoint's condition key to a fixed value through `StringEquals`. That value, which marks a token as long-term, is `LONG_TERM`. Users can still generate such tokens under this policy.